**I'm new to this. If I self-host sandboxes for Claude Managed Agents, do I have to put my environment key in every pod where the agent runs commands?**

You don't, because a sandbox pod never sees the environment key. In the Kubernetes setup from the `sandboxes/` directory of anthropics/anthropic-cli, a single pod named `cma-dispatcher` holds that key.

The dispatcher polls the environment's work queue and gives each session a sandbox pod of its own. It then hands that pod a work secret over TLS. The work secret embeds a short-lived session token, so what arrives in the sandbox is that session's secret while the environment key remains with the one dispatcher pod.